**We haven't hooked up Slack. What happens to gap notifications in the regulatory-legal plugin, and if we do connect it, will owners get pinged every day?**

Without the Slack MCP configured (the connection that lets the plugin send Slack messages), the gap-surfacer skill in Anthropic's regulatory-legal plugin does not send Slack notifications. It falls back to flagging the matter in the status report, noting that the owner notification was not sent so that someone can follow up manually.

With Slack connected, owners are not reminded daily. The skill sends no more than one reminder per 7-day period per gap, and it records reminder timestamps in the tracker to avoid repeats. Each message is also previewed to the user and needs an explicit yes before it is sent.